Claude Code in VS Code gained three conversation features in version 2.1.286. Bookmarks let a user save Claude's responses and keep them in view in a Bookmarks side panel. After a question card is answered, a Questions row shows each question Claude asked with the user's picks. Option previews on question cards show the highlighted choice's mockup or snippet beside or under the options.